**I picked Shadow mode in the Inference hooks settings but my server gets no traffic. I left Enforce verdicts off since I don't want to enforce yet.**

That switch is the cause. With **Enforce verdicts** off, your AI security server is never contacted. Shadow mode, where verdicts are returned but a deny blocks nothing, takes two settings: set **Mode** to **Shadow mode** under **Failure handling**, then turn on **Enforce verdicts** so prompts flow to your server. Allow about a minute. While it's active, the page displays a **Shadow mode — not blocking** badge.

When you're done, set **Mode** back to **Allow the request** or **Block the request**. Verdicts are enforced again once enforcement is on. These settings need the Owner or Primary owner role in a Claude Enterprise organization.